A technical writer named Tomás has a script that sends Claude Code back to work whenever a changelog entry is missing. It keeps objecting until Claude Code overrules it, so he started sketching a temp file to remember whether the script had already objected.

He doesn't need the file. His script is a Stop hook, a shell command that can block Claude from stopping, and its JSON input includes a `stop_hook_active` field. When the field is `true`, the hook has already triggered a continuation and should exit early:

```bash
#!/bin/bash
INPUT=$(cat)
if [ "$(echo "$INPUT" | jq -r '.stop_hook_active')" = "true" ]; then
  exit 0  # Allow Claude to stop
fi
# ... rest of your hook logic
```

Exit code 0 allows Claude to stop, and the changelog check goes below that test. This avoids the block cap, where Claude Code overrides a Stop hook after eight consecutive blocks with no tool call from Claude in between.